A general counsel at a consumer electronics company worries that bad news lands nowhere. Someone finds a problem with a product name or a patent, and nobody knows who should hear about it or who makes the call. The cold-start-interview skill, the setup interview for the ip-legal plugin in Anthropic's claude-for-legal GitHub repository, addresses this in Part 5, Escalation, which takes 1-2 minutes. It tells Claude to ask two things for each of three finding types: who gets the memo, and who decides.

The three types are a clearance conflict, meaning a meaningful hit on a proposed mark; an FTO (freedom-to-operate) blocker, meaning a patent the product plausibly reads on; and OSS (open-source software) copyleft, meaning a GPL-family dependency in a product the company distributes. She names the recipient and the decider for each one.